A startup founder discovers that an intern pasted one of the company's API keys into a public forum post. She wants that key permanently dead, with no option for anyone to switch it back on.

Among the Claude API's Organization endpoints, Revoke API Key does this:

```
POST /v1/organizations/api_keys/{api_key_id}/revoke
```

It turns an API key off for good, and this can't be undone. That permanence separates it from `POST /v1/organizations/api_keys/{api_key_id}/disable`, which turns a key off only until it's enabled again through the `/enable` action. Since she never wants the exposed key to work again, revoking fits her goal. Because the action is final, she confirms that the ID she puts in place of `{api_key_id}` belongs to the exposed key before sending the request.